Hana maintains a Claude Code plugin named `my-plugin` that ships a `code-reviewer` agent. Reading her test results, she finds some runs complaining that the agent doesn't exist, and she starts hunting for a typo.

No typo is needed to produce that error. `claude plugin eval` (Claude Code v2.1.269 or later) runs each case with the plugin and without it by default, and the runs without it are the no-plugin baseline. When Claude dispatches a plugin agent in a baseline run, the Agent tool call fails:

```text
Agent type '<plugin>:<agent-name>' not found. Available agents: ...
```

This error is expected. The list names only agents that exist without the plugin, such as the built-in subagents. In runs with the plugin loaded, Claude can dispatch the agent by its namespaced name, `my-plugin:code-reviewer`. Hana can confirm that the failures sit under `cases[].arms.without` in the JSON result, or pass `--ablation none` to skip baseline runs.